**Is `tokio::spawn` right for blocking tool code?**

*I assumed `tokio::spawn` was the answer for every slow tool in my Rust Claude Managed Agents loop. One of my tools is a plain blocking function, though. Same treatment?*

No. Blocking code goes into `spawn_blocking`. The goal is identical in both cases: the loop that calls `stream.try_next()` on the session's event stream has to keep reading while a custom tool runs or an approval is pending. What differs is the kind of code. Slow tools and approvals move into `tokio::spawn` in general, and the ones written as blocking code move into `spawn_blocking`. Left inline in the loop, either kind means that your client for the beta Managed Agents API answers just one call at a time.